Ricoh USA is a company that offers workplace solutions and digital transformation services designed to manage and optimize the flow of information across businesses. As of August 2023, it was using Anthropic's Claude 2 model on Amazon Bedrock to infuse generative AI into its operations. Anthropic listed Ricoh USA among the teams building with Claude 2 in its announcement of August 23, 2023.